A customer at Dev's computer repair shop asked him why AI assistants that can hold a conversation and write text seem so capable now, and Dev realized he had no short answer. He wanted one he could give accurately across the counter.

Assistants like Claude are large language models (LLMs), a form of generative AI, meaning AI that creates new content instead of only analyzing existing data. Three developments made modern LLMs possible. The first is the transformer architecture. The second is vast training data. The third is massive compute, the processing power used in building them. Dev's short answer can name all three together: a model design, an enormous amount of data, and a very large amount of computing power.